`disabledBuiltinTools` accepts entries such as this one in third-party (3P) deployments of Claude Desktop:

```
WebFetch(domain:example.com)
```

Version 20.24353.0, released on 2027-01-05, changed the reach of such entries so that they apply to web fetch in chats, in tasks and in Code sessions alike. The entry names the `WebFetch` tool and a domain.